**A test that waits for an error which never arrives**

The QA engineer on a beekeeping advice bot blocks one forum and writes two tests. The first has the agent open a forum page, and the second has it search for a topic the forum covers. Both expect an error, and only the first one gets it.

That is how the two web tools of Claude Managed Agents (beta header `managed-agents-2026-04-01`) treat a domain that their `allowed_domains` or `blocked_domains` list does not allow:

- `web_fetch`, which loads a URL, returns an error result to the agent. The `agent.tool_result` event has `is_error: true`, and its content names the error code `url_not_allowed`.
- `web_search` omits the disallowed results.

The fetch test should assert on that event and code. The search test needs a different check: that no returned result comes from the forum's host. Each tool has its own list, so the forum belongs on both entries.